A logistics company's operations director hears from a peer that Claude can now be kept from reading labeled Microsoft 365 documents. His company is also on an Enterprise plan, yet his team doesn't seem to have the option, and he asks why.

The option is sensitivity label blocking, which lets an organization pick Microsoft Purview sensitivity labels so that Claude won't read the content of files and email carrying them, on a best-effort basis. As of Anthropic's November 18, 2026 announcement, the public beta was rolling out gradually on Enterprise plans, so some organizations would get it later than others. Some organizations can't use it, including those with HIPAA-ready configurations. An Enterprise plan alone therefore doesn't settle availability. Where it is available, an Owner turns it on in claude.ai under Organization settings > Data and privacy > Blocked sensitivity labels.